`depmap_python.py`, `depmap_ts.mjs` and `depmap_c.py` are the dependency-map scripts of Anthropic's Claude Code Migration Kit, verified on test fixtures in a sandbox on 2026-06-10. The Python script detected a relative-import cycle as one batch, excluded externals and gave byte-identical output across runs. The TypeScript script detected an import/export-from/require cycle, excluded bare specifiers and was deterministic. The C script detected a quoted-include header cycle (bar.h ⇄ foo.h) and excluded system headers. The results appear in the kit's RUN-NOTES.md.